# Reference card: effort rules in Claude for Foundation Models

Claude for Foundation Models is the beta Swift package that exposes Claude through Apple's Foundation Models framework on the OS 27 betas. Claude has five effort levels: `low`, `medium`, `high`, `xhigh` and `max`. The framework has its own per-request reasoning hints, and this card shows how the two meet.

**Which setting wins**

| Situation | Result |
|---|---|
| `fixedEffort:` is set on `ClaudeLanguageModel` | That level applies to every request and overrides per-request reasoning hints |
| No effort is sent | The Claude API uses the model's default level, which varies from model to model |

**Going above high**

The framework's named reasoning levels end at high. There are two routes past that ceiling:

- For one request, pass a custom reasoning level that names the Claude effort: `.custom("xhigh")` or `.custom("max")`. The name maps directly.
- For all requests, pin the level. This line pins `xhigh` on Claude Opus 5.5, with `auth` standing for your credential:

```swift
ClaudeLanguageModel(name: .opus5_5, auth: auth, fixedEffort: .xhigh)
```

**What a model permits**

The level you choose has to be one the model accepts. Each `ClaudeModel` value lists which of the five levels its model takes, and some models take no effort setting.

**Why the declaration matters**

Effort levels are one of five capabilities a `ClaudeModel` declares. The others are sampling parameters, adaptive thinking, structured output and image input. The package reads these to decide which request fields to send, since a field the model rejects produces a hard error. Compiled-in constants such as `.opus5_5` come with correct capabilities.